**Is Claude Code's Vim mode full Vim? Wondering how much of my usual editing will carry over to the prompt box.**

It isn't full Vim. The Vim-style editing mode for Claude Code's prompt input supports a subset of the motions and operators from NORMAL and VISUAL modes. Examples of what works:

* `hjkl` for navigation
* `v` and `V` for selection
* `d`, `c` and `y` combined with text objects

Because it's a subset, don't assume every command you know is available. The Vim editor mode reference in the Claude Code docs has the full key table. Turn the mode on through `/config` → Editor mode, or set `editorMode` to `"vim"` in `~/.claude/settings.json`.